**Q: My understanding was that a Claude Managed Agents agent uses either the built-in tools or an MCP server's tools. Do I need two agents to get both?**

No, one agent can hold both. The `Tools` list accepts the built-in agent toolset and an MCP (Model Context Protocol) toolset side by side. In the Go SDK, give each its own `anthropic.BetaAgentNewParamsToolUnion` entry in the params for `client.Beta.Agents.New` (beta namespace):

```go
Tools: []anthropic.BetaAgentNewParamsToolUnion{
    {
        OfAgentToolset20260401: &anthropic.BetaManagedAgentsAgentToolset20260401Params{
            DefaultConfig: anthropic.BetaManagedAgentsAgentToolsetDefaultConfigParams{
                PermissionPolicy: anthropic.BetaManagedAgentsAgentToolsetDefaultConfigParamsPermissionPolicyUnion{
                    OfAuto: &anthropic.BetaManagedAgentsAutoPolicyParam{},
                },
            },
        },
    },
    {
        OfMCPToolset: &anthropic.BetaManagedAgentsMCPToolsetParams{
            MCPServerName: "github",
        },
    },
},
```

`OfAgentToolset20260401` selects the built-in toolset, while `OfMCPToolset` brings in the tools of the server declared as `"github"` in the agent's `MCPServers` field.